`compact-2026-09-04` is the header used for on-demand compaction on the Claude API. On-demand compaction lets an application decide when a conversation gets summarized. As Anthropic announced on September 14, 2026, the feature is in beta and is offered on select models, so the header applies to a beta capability with limited model coverage.